# Notice to application teams: test traffic only until we give the all-clear

**Subject:** Our workspace on Claude Platform is getting a customer-owned bucket

Tomorrow we attach our Amazon S3 bucket to the workspace, which has had no bucket until now. This is customer-owned storage under Enterprise Frontier Safeguards (EFS), a beta feature that stores Sealed Safety Data in our own cloud account.

**What we ask of you.** Send only test requests that contain no sensitive data. We will watch the `slab/` and `safeguards-data/slab/` prefixes for new objects, then wait another 10 minutes before the all-clear. Anthropic's servers don't all pick up the change together, so Sealed Safety Data might go to Anthropic-managed storage until that wait is over. No other workspace writes to this bucket, which is why new objects are usable evidence here.

**What you may notice.** A Messages API request can return a 503 error with the code `storage_not_ready`. On Claude Platform, the response to that is to try again in a minute. The bucket may also read **Active** under **Storage destinations** in the Claude Console while no objects are arriving. That is expected even after a successful setup, so please don't read it as a go signal.

**How long it takes.** The switch usually completes within 10 minutes, with no guarantee. Turning off Anthropic Human Review can take up to 2 hours, and Anthropic's review team might still review the workspace's data until then. If neither prefix has new objects after 4 hours, we will contact our Anthropic account team.

**A question we've already had.** On Claude Platform, an existing workspace on Legacy Zero Data Retention (ZDR) that gets its first bucket is an exception: while the change is pending, Anthropic retains no more of its data than on Legacy ZDR. Our workspace isn't on Legacy ZDR, so the exception doesn't apply.